**Our company logs in to Claude with SSO. I've allowed claude.ai, claude.com and platform.claude.com. Is that enough for `claude auth login`?**

Single sign-on (SSO) needs more. To complete Claude Code's `claude auth login` with SSO, also allow egress to `api.workos.com` and `sso.claude.com` from the machine where your browser runs. Then check your identity provider's SSO settings for Claude: if the redirect URI or Assertion Consumer Service (ACS) URL is on `auth.workos.com`, allow that domain too.

For a claude.ai account, the browser additionally loads `assets-proxy.anthropic.com`, `hcaptcha.com`, `*.hcaptcha.com`, `captcha.claudeusercontent.com`, and `challenges.cloudflare.com`. When you're deploying self-hosted environments (public beta on Team and Enterprise plans), this login is a host-side flow, so don't widen session-container egress for it.